**Send the complete block when switching multiagent types**

A partial `multiagent` update is unsafe when an agent is changing from one block type to the other. Picture an agent in the Claude Managed Agents beta whose update uses `multiagent_20261001` while the saved block has a different type. Nothing is merged: the request overwrites the saved block entirely, and omitted settings get default values, so the request should spell out every setting the agent needs. Whole-block replacement applies whenever the stored block or the update has the `coordinator` type.